**Replacement characters or a changed encoding after an older Claude Code edit**

When older releases of Claude Code edited a file that wasn't valid UTF-8, every byte they couldn't decode was stored as the replacement character `U+FFFD`. That was the behavior of Edit and NotebookEdit prior to v2.1.296. Overwriting such a file and saving the result as UTF-8 was possible with Write prior to v2.1.299. Current versions refuse these changes with `File is not valid UTF-8`, and the remedy on the older ones is updating.